A junior developer at a logistics firm is handed a mixed list of PDF chores and cannot tell which Python library suits which job. Anthropic's pdf skill, the PDF guide for Claude in the anthropics/skills GitHub repository, settles this in its Quick Reference table, which names a best tool per task:

- Merging PDFs goes to pypdf, using `writer.add_page(page)`.
- Splitting PDFs also goes to pypdf, one page per file.
- Extracting text goes to pdfplumber, using `page.extract_text()`.
- Extracting tables goes to pdfplumber, using `page.extract_tables()`.
- Creating PDFs goes to reportlab, with Canvas or Platypus.
- OCR (reading text from images) of scanned PDFs goes to pytesseract, after the PDF is converted to images.

To pull a rate table from a carrier's PDF, she picks pdfplumber. To build a new report, she picks reportlab. For a scanned delivery slip, she converts it to an image and then uses pytesseract.